On Monday morning, half of a design studio can't get into Claude. Over the weekend, an administrator preparing a Claude Cowork rollout on Claude Enterprise made the company login mandatory before all accounts had been set up.

The setting involved is "Require SSO for Claude", which enforces single sign-on (SSO). Enforcing it early locks out everyone who isn't yet provisioned, and those users can't get back in on their own.

Recovery depends on who still has access. An Owner who can still sign in can usually turn off "Require SSO for Claude". If that isn't possible, the organization has to contact Support.

Before enforcing SSO again, the administrator should finish and test two things: the identity provider groups and their mappings, and the role-based access control (RBAC) roles that decide which Claude product surfaces each group can use.